One workload, one namespace or an entire trust domain: a Workload Identity Federation rule can admit SPIFFE workloads to the Claude API at any of these scopes, and the tightest workable scope is the right one. The whole domain is admitted by `spiffe://prod.example.com/*`. A single namespace is admitted by a path such as `spiffe://prod.example.com/ns/inference/*`. A lone workload is admitted by writing out its complete SPIFFE ID and leaving off the trailing `*`. Each of these values goes in the rule's `match` block, in the field named `subject_prefix`.